Users in the United States, Japan and Brazil on Claude's Max, Team or Enterprise plans gained access to an early beta on April 15, 2025, enabled with a toggle in chat. "Max" in that list covers what are now the Max and Ultra plans, according to an editor's note that Anthropic applied to the launch post's mentions of Max from before October 30, 2026. The early beta was of Claude's Research feature.